During an architecture review, Priya is asked whether a Model Context Protocol (MCP) server that rejects a request without saying where its authorization details live is breaking the underlying OAuth standard. She needs the exact wording to settle the argument.

MCP proposal SEP-985, created 2025-07-16, quoted the relevant sentence from RFC 9728, Section 5: "A protected resource MAY use the WWW-Authenticate HTTP response header field, as discussed in RFC 9110, to return a URL to its protected resource metadata to the client." Protected resource metadata is the document that gives the client the authorization server URL.

Because the RFC says MAY, SEP-985 argued that MCP could be more flexible than its then-mandatory header while staying RFC-compliant. The proposal itself settled on SHOULD for servers. It is Final and historical, so Priya cites the current MCP specification for MCP's present requirement.